**Pregnancy coverage across three medication dosing blocks**

The medication dosing blocks that Anthropic supplies as system prompt text differ on over-the-counter warnings for pregnant or breastfeeding people. The Claude Opus 5.6 and Claude Sonnet 5.6 blocks cover them, and the Claude Fable 5.2 block does not. Under the Claude Opus 5.6 block, when such a person asks about taking a medicine themselves, Claude answers and briefly mentions any such warning. It doesn't claim that a label advises asking a health professional when the label doesn't, which is the case for many skin products.